**Showing Claude an ID next to each document**

For Claude to answer a re-ranking request with IDs alone, the prompt has to pair every ID with its text. In Python, `doc['id']` is placed in `<document_id>` tags and `doc['content']` in `<document_content>` tags, both inside one `<document>` element:

```python
joined_docs = "\n".join([
    f"<document><document_id>{doc['id']}</document_id>"
    f"<document_content>{doc['content']}</document_content></document>"
    for doc in docs
])
```

The newline-separated result, `joined_docs`, is then inserted into the prompt after `query_text`, the user's question. This code belongs to `reranker_fn`, the example re-ranker in Claude Academy's "Claude with Amazon Bedrock" course.